**I keep hearing "interceptor" in discussions of API clients. What does the Anthropic SDK call that, and when should I reach for it?**

The Anthropic SDK calls it middleware, and "interceptor" is another name for the same hook. Middleware is code of yours that runs before the SDK's HTTP client sends a request and again after the HTTP client receives the response, which lets it intercept and modify both.

Reach for it when a concern applies across many calls instead of belonging to a single one. Typical jobs are logging traffic, applying custom retry logic, annotating outgoing requests, and sending a declined request to a fallback model. You supply the middleware when you create the client, so the individual API calls in your application do not need to carry that logic.